Every evening a scheduler at a catering marketplace closes out agent jobs that look quiet. Some nights it logs a 400 error. Other nights the call succeeds, and a supplier comparison that was still in progress ends early.

Both outcomes are possible when archiving a Claude Managed Agents (beta) session that has a workflow run open. Archiving blocks new events while preserving history. The status `idle` means only that the agent is waiting for input, and a workflow run can still be open at that point. In that state the archive call might return a 400 error, or it might succeed and end the run.

The scheduler should deal with runs first. It can send a `user.message` asking the agent to stop its runs, or wait until each run has ended if the results matter. Once the session is `idle`, it can archive, shown here in Python:

```python
client.beta.sessions.archive(session.id)
```